**Pinning the eval runner**

Pinning the runner means holding the eval runner and its dependencies fixed for a whole hill-climbing loop, the series of change-and-re-run rounds used to improve a Claude-powered app. Rounds stop being comparable if the serving platform or harness changes execution semantics partway, such as environment reuse, batching or defaults. Alongside the pin, any semantics the eval depends on, for instance one environment per case, are verified from run artifacts and not assumed.